Finding the agreement that covers your customers' Claude traffic for zero data retention (ZDR) means opening Anthropic's Verification Portal. The address is https://portal.anthropic.com/programs/platform-terms, though an organization on Claude Platform on AWS or Claude Models on Google Cloud (Anthropic managed) gets there through the Claude Console. If you agreed to ZDR terms in the past, check with your account team beforehand about needing new ones. Once inside, the place to look is **Platform Zero Data Retention terms**.